**1 hour, 30 days, 1 hour: token lifetimes in Anthropic's authentication example**

One hour for access tokens, 30 days for refresh tokens and one hour for password reset tokens are the lifetimes in the authentication example of Anthropic's "Scaling agentic coding across your organization". The first two are constructor defaults:

```python
def __init__(self, secret_key: str, db_connection,
             access_token_expire_hours: int = 1,
             refresh_token_expire_days: int = 30):
```

The reset lifetime is written directly as `timedelta(hours=1)`. A `type` field of `access`, `refresh` or `reset` tells the three apart, alongside `user_id`, `exp` and `iat`. The sample `AuthSystem` class creates each one with `jwt.encode(payload, self.secret_key, algorithm='HS256')`.